**Does it cost anything for Claude to sit in a noisy channel?**

*We'd love to add Claude Tag to our busiest Slack channel, but there are hundreds of messages a day and I'm nervous we'd pay for every one it reads.*

Reading is not billed. Claude reading a channel it belongs to doesn't draw from your organization's usage balance, whether or not anyone tags it. On the analytics page at `claude.ai/analytics/claude-tag`, this activity is the Monitoring category, which shows as not billed.

The cost to watch is what can follow the reading. If Claude starts a working session on its own in that channel, the session does bill to the balance, under the Proactive category. Switching off the channel's Respond automatically setting stops Claude from starting such work.